**Q: `new_context` appears on several Claude Code spans with different contents. What is it?**

Its meaning depends on the span. The attribute exists only under Claude Code's detailed beta tracing (`ENABLE_BETA_TRACING_DETAILED=1` plus `BETA_TRACING_ENDPOINT`, for debugging only), and it is outside the stable span schema.

| Span | What `new_context` holds | Gating variable |
| - | - | - |
| `claude_code.interaction` | The user prompt | `OTEL_LOG_USER_PROMPTS` |
| `claude_code.llm_request` | New user messages and tool results sent with the request | `OTEL_LOG_USER_PROMPTS` |
| `claude_code.tool` | The tool call's result | `OTEL_LOG_TOOL_CONTENT` |

On the tool span, `new_context` is absent for `REPL` and `Poll`, the tools that run Code Mode code and return its output. Values over the content limit (60 KB by default) are truncated.